Progressive disclosure, reference files, and executable scripts are three techniques for organizing larger skills in Claude Code. A skill is guidance that you write once and that Claude Code reads automatically when a request matches it. The Claude Academy course "Introduction to agent skills" teaches how to organize larger skills using all three techniques.